To have Claude look at a Blender scene and act on it directly, Claude needs a route into the running application. Blender's Python API is that route: through it, Claude can inspect the open scene and make changes to it. The feature that provides this access is the Blender connector, which is added in Claude Desktop and paired with an add-on installed inside Blender on the same machine.